On Android, the `zoomphonecall` and `tel` URI schemes are unsupported, and system limitations are the stated reason. This matters when Zoom Phone URI launches are inconsistent, since handling platform caveats is one of the checks for that problem. The caveat is reported in the Phone troubleshooting guide of the Zoom Plugin, a partner-built Claude plugin, which attributes it to an explicit note in the docs.